"It's only a config change," reads the pull request at an elevator maintenance company, which adds one ID so that Claude can look up service manuals from the technicians' Slack channel. The reviewer isn't sure that description holds.

It understates the effect. A Claude Tag Bundle gives Claude tools in the Slack channels and workspaces it's attached to, and it can load plugins into Claude's sessions there. Plugins bring components such as skills, hooks, and MCP servers. Once the manuals plugin joins the Bundle's list through the Claude Tag API (beta, Claude Enterprise organizations only), its hooks and MCP servers run in the sessions that use that Bundle.

The reviewer should therefore treat the request as one that runs code: check which hooks and MCP servers the plugin contains, and which channels and workspaces the Bundle is attached to.